**Our existing agent calls Claude through Converse on bedrock-runtime. Can I add long-running tool calls to it without changing that?**

Not with async tools. On Amazon Bedrock (bedrock-runtime), Claude's async tools work through InvokeModel only, and Converse doesn't offer them. To let Claude keep working while a slow tool runs, send those requests through InvokeModel with a supported model such as Claude Sonnet 5.6, declare the wait tool in `tools`, and answer the slow call with a `tool_result` block whose `status` is `"running"`. The wait tool is what Claude calls when it has nothing to do until a result arrives.

A second limit concerns where you deploy: async tools on bedrock-runtime are not available in AWS GovCloud.